**Retrospective: the week a side project on Claude Ultra credits hit two billing surprises**

**Background.** A developer ran a podcast summarizer on the Claude API. The Claude Console organization was linked to a Claude Ultra plan and held only the $200 USD of monthly included credits, with nothing purchased.

**Surprise one.** The developer started a Claude Code session against that organization while most of the balance was unspent. Claude Code displayed:

```text
Credit balance too low · Add funds: https://platform.claude.com/spending/billing
```

The balance wasn't empty. API credits from Max, Ultra, and Team plans don't cover Claude Code, so an organization that holds only those credits has nothing to pay for the session with.

**Surprise two.** The Cost page in the Console (`platform.claude.com/spending/cost`) showed the summarizer on course to use up the credits early. Monthly cost depends mostly on which model an application calls and how often it runs, and this job ran every hour with one model for every step.

**Actions taken.**

1. The developer reviewed each step and picked a model suited to that task.
2. The long instructions repeated in every request were moved to prompt caching.
3. Back-catalog episodes, which nobody was waiting on, went to the Message Batches API at 50 percent lower cost.
4. On the Billing page (`platform.claude.com/spending/billing`), the developer bought credits and enabled auto-reload. API requests now carry on with purchased credits after the included ones are gone, and auto-reload tops up the purchased balance.